# Worked example: a developer's afternoon with Claude Desktop

Priya is a backend engineer. She wants Claude's help with a bug that is described in a JIRA ticket, explained further on a Confluence page, and located in a repository on her laptop. Her company has built desktop extensions for Claude Desktop. These are installable packages, each running a Model Context Protocol (MCP) server locally on her machine.

**Reading the ticket.** JIRA and Confluence are behind the company firewall. A desktop extension connects to them from inside, so neither system is exposed on public infrastructure for Claude's sake.

**Signing in.** Priya logged in through single sign-on (SSO) that morning. The extension uses her existing SSO and browser sessions automatically. She has no token to manage, and her credentials remain securely on her laptop.

**Fixing the code.** Direct filesystem access lets Claude edit the source files and carry out Git operations. An extension can also integrate with tools she has installed locally, such as Docker, her IDE and a database. Control of desktop applications via local APIs and integration with hardware for specialized workflows are open to extensions as well, though this bug needs neither.

**Why not a remote connector?** The repository and the Docker installation are on her machine, and remote connectors cannot reach local resources like these. A desktop extension can.

Her company follows a pattern that enterprises use with desktop extensions: Claude connects securely to development tools and databases, while the organization holds complete control over authentication, authorization and audit logging.